**Sessions and deployments that outlast their creator's Google Cloud access**

Sessions and scheduled deployments (beta) in Claude Managed Agents keep running after the identity that created them loses Google Cloud access. On Claude Models on Google Cloud (Anthropic managed), the Anthropic-run Claude API used through a Google Cloud project, access is checked only at creation. For that reason, review what an identity created whenever you remove a user or rotate a service account. A deployment is stopped by pausing, updating or archiving it. A session is stopped with a `user.interrupt` event, with no `user.message` event after it, and a wait for `idle` status.